Two colleagues at a travel agency are building a tool that summarizes guest reviews. One has never written instructions for an AI model. The other has done it for a long time and is tired of starting each one from an empty page. Both wonder whether the same tool could serve them.

Anthropic designed the prompt generator in the Anthropic Console, announced on May 20, 2024, for both kinds of user. It is meant to help people who are new to prompt engineering, the craft of writing effective instructions for a model, and to save time for experienced prompt engineers.

The same advice applies to each colleague. Anthropic says the best results come from giving the generator detailed information about the task and the desired output formatting. "Summarize reviews" gives it little to work with, so they should explain the task fully and spell out how each summary should look.